**How a repository rule can displace stricter organization rules**

Adding an approval rule to one GitHub repository can loosen its review requirements by accident. When a company has a Claude Approvals organization policy, the repository's new rule can take the place of the organization's rules, and stricter ones aren't protected from this. To preserve a particular organization rule, first edit the organization policy and give that rule `nested: inherit`, then add the repository rule. Before editing, consider that the change isn't limited to one repository: all repositories matched by that organization rule are affected.